# How Claude Tag authenticates to Google Cloud without a key

Claude Tag can call Google Cloud APIs through workload identity federation. No service account key is stored in Claude. Claude instead presents a short-lived identity token to a workload identity pool that you create, exchanges it there, and calls Google Cloud with the result.

The token says who is asking. It names your organization and the agent making the request, where an agent is Claude's identity in one Slack channel. Its issuer is `https://identity.anthropic.com/agents`, and its subject has this shape:

```text
wimse://identity.anthropic.com/org/<your organization ID>/agent/<agent ID>
```

Everything up to the final `/agent/` is the subject prefix, which all of your agents share. The organization ID between `/org/` and `/agent/` appears again as the token's `tenant` claim.

Every Claude Tag organization's tokens come from that same issuer, so trusting the issuer alone doesn't identify your organization. That job belongs to the attribute condition, the expression on the pool's provider that decides which tokens to accept. Google treats the condition as optional, and nothing checks it for you. A pool without one lets agents of every other Claude Tag organization authenticate. A condition on `assertion.sub` supplies the subject check that every Claude Tag connection type needs.

One choice comes before any setup, which is the identity that Claude acts as. In the first form, Claude is the federated identity itself and IAM roles are granted to it directly. In the second, Claude acts as a service account that you create. In either form, withhold permissions that let Claude run its own code as a service account, such as `iam.serviceAccounts.actAs`, because that code could obtain a Google credential that works outside Claude.